Semantic color, in the Zoom plugin's message card reference, means choosing a color in a Zoom Team Chat chatbot card for what it signifies. The reference recommends green `#10b981` for success, red `#ef4444` for errors or destructive actions, blue `#3b82f6` for info and orange `#f59e0b` for warnings. It advises against random colors that carry no meaning. A `section` component, which groups other components, takes a hex color in `sidebar_color`, here green for a success message:

```javascript
{
  "type": "section",
  "sidebar_color": "#10b981",
  "sections": [
    { "type": "message", "text": "✅ Build completed successfully" }
  ]
}
```